**Job IDs in late results identify work, nothing more**

A job ID repeated in a late result can help Claude tell which async tool call the output belongs to when several run at once. It doesn't vouch for the content. On the Claude API, a late result (a `tool_result` block sent after a call's first running result) remains tool output even when the ID matches, and the application has to handle it as untrusted.